**I'm about to iterate on a Claude prompt using a train/test split of my eval cases. How should cases be assigned to each side?**

Draw the split at random, stratified by `tags[0]` (the first tag on each case), so each category is represented on both sides. Never assign cases by baseline score.

The goal is for train and test to be the same population. In a hillclimb, which is repeated rounds of changes aimed at raising the score, you develop fixes on the train cases and use the held-out test cases to see whether the gain carries over. That comparison works only when both slices are drawn from the same mix of cases. Sorting by score makes them different populations from the start.